# Planning Memo: Panels for a Claude Enterprise Reporting Dashboard

Reporting dashboards are one of the intended uses of the Claude Compliance API's directory endpoints, along with seeding eDiscovery (electronic discovery) user lists and reconciling group membership against an external system of record. This memo maps each proposed panel to its data and to the scope it needs on the Compliance Access Key.

| Panel | Data | Scope |
| --- | --- | --- |
| Organizations | Linked organizations under the parent | `read:compliance_org_data` |
| Members | Users in each organization | `read:compliance_user_data` |
| Roles | Roles defined on each organization | `read:compliance_org_data` |
| Groups | RBAC or SCIM-provisioned groups | `read:compliance_org_data` |
| Group members | Members of those groups | `read:compliance_user_data` |
| Settings | Effective settings | `read:compliance_org_data` |

RBAC is role-based access control, and SCIM is System for Cross-domain Identity Management. A later panel built on the user-preference endpoint, which is in beta, would also need `read:compliance_user_data`.

**Members panel.** Label it as current membership. The endpoint lists active members only and drops a removed user at once. History for that user stays in the Activity Feed, under the same `user_...` ID, for the full retention window.

**Role columns.** Show built-in and custom roles separately. `organization_role` holds the built-in level: `owner`, `primary_owner`, `admin`, `membership_admin`, `billing`, `developer`, `claude_code_user`, `managed`, or `user`. It is independent of the custom RBAC assignments returned by List roles.

**Settings panel.** The effective-settings endpoint reports the data-privacy, security, and capability settings actually in force for a single organization, so the panel shows one organization's settings per response.